Sofia is a mobile developer who juggles several feature branches, each in its own worktree, a separate working copy of the repository. During a Claude Code session that moved out of one worktree, she sees `This conversation is still filed under the worktree or folder that it left`. She wants to pick the conversation up later and isn't sure from where.

The message says where Claude Code has the conversation filed: under the worktree or folder that it left. She doesn't need to work out how to reach it, because Claude Code prints a command together with the message. To resume the conversation, Sofia runs that printed command. She copies it from the output so that she has it when she comes back to the work.